A documentation team wants an agent to update a website's source code to match a style guide kept as a PDF. Their workaround is pasting files into the prompt. Claude Managed Agents can put both on disk in the session's sandbox as resources.

The code arrives through a `github_repository` resource, which takes the repo URL and optionally `mount_path` and `checkout`. Its token, the `authorization_token`, is supplied at session setup. The style guide is a seed file: it is uploaded through the Files API and then mounted with this shape:

```
{type: "file", file_id, mount_path}
```

Seed files are mounted read-only, so the agent can consult the guide but not alter it. The repository mount is filesystem-only. The agent edits there and pushes a branch via `bash`, but opening a pull request also needs the GitHub MCP server and its `create_pull_request` tool.